# Retrospective: making a Claude report-building agent look less idle

**Background.** An internal agent on the Claude API gathers data through several tool calls, then passes a long report to a user-defined `save_report` tool. Users often could not tell whether it was working. The team made three changes.

**Change 1: progress notes.** The `display` field on the thinking configuration decides what streams while the model thinks. For an agent UI it can stream the brief progress notes written between tool calls. Only some Claude models write such notes, so the team first confirmed support for its model in the thinking documentation.

**Change 2: a status line.** The application began showing the name of the tool currently running. This fills the same gap from the application's side and does not depend on the model writing notes. A voice product gets the equivalent effect from a short spoken holding phrase at the start of a tool call.

**Change 3: a live draft.** Eager input streaming, also called fine-grained tool streaming, works on user-defined tools and lets an application show a long tool input while Claude is still writing it. The team rendered the report in a preview pane as it arrived. Two safeguards went in. Because the streamed input can be invalid JSON, the code handles that case before `save_report` runs. Early activity was also limited to what can be undone, so the preview can be discarded and nothing is sent out from it.

**How it was judged.** The main number was the time until a user first saw anything. Time to first text and time to finish were recorded next to it, since display settings can push the answer later. The eval was run on the changes too.